**I'm new to the LSEG Financial Analytics Plugin in anthropics/financial-services. Do I have to give `/analyze-fx-carry` a tenor and a date every time, or just the currencies?**

Only the currency pair is required, for example USDJPY, EURUSD or AUDUSD. The target tenor, meaning the forward horizon being priced, is optional and defaults to 3M. The valuation date is also optional and defaults to today. The command's argument hint shows the pair in angle brackets and the tenor in square brackets:

```
<currency pair e.g. USDJPY> [tenor e.g. 3M]
```

So a run on dollar-yen at the three-month tenor can be written like this, and leaving off `3M` gives the same tenor:

```
/analyze-fx-carry USDJPY 3M
```